**The "Memory" option in Claude's "+" menu**

"Memory" in the "+" menu of a Claude chat turns memory off for that single chat. It works for chats inside a project and for chats outside one. Timing matters: the option has to be turned off before the first message is sent. When a project chat is started this way, it doesn't use the project's memory and doesn't add anything to it.